The mock-connectors reference in Anthropic's launch-your-agent Claude Code skill supplies template JSON schemas for typical endpoints: `slack.post_message`, `email.create_draft` / `email.send`, `issue.create` (Linear / Jira / GitHub Issues), `webhook.post` (the founder's own backend), `calendar.create_event`, `crm.create_note` and `broker.place_order`. Each one can serve as the payload shape for the outbox mock, as the `input_schema` of a custom tool, or both. The schemas are trimmed to the fields that matter and are meant to be extended to fit the founder's real system.